Olga's lab-notebook assistant sends a fixed reasoning allowance with every call. She wants to try Claude Mythos Preview (`claude-mythos-preview`) and wonders whether she must rewrite the request first.

She doesn't have to. Claude Mythos Preview accepts extended thinking, the mode with thinking type `"enabled"` and `budget_tokens`. It also supports adaptive thinking and effort, so she can test either approach on the Claude API.

Anthropic's model support table words the entries differently. For Claude Opus 4.6 and Claude Sonnet 4.6, extended thinking reads "Yes, deprecated". For Claude Mythos Preview it's a plain "Yes". Olga should keep in mind that extended thinking as a feature is deprecated, and that the migration path moves requests with `budget_tokens` to adaptive thinking and effort.